A subtitle-translation tool worked while it signed requests with AWS SigV4. After switching to an API key, it lost access, even though its IAM policy still allows inference on its workspace. On Claude Platform on AWS, authenticating with an API key requires the action `CallWithBearerToken`. This action is route-less, meaning that it maps to no API path, and it does not bind to a workspace ARN. Listing it in a statement scoped to the workspace therefore does not grant it.

The fix is an additional statement in the policy:

```json
{
  "Effect": "Allow",
  "Action": "aws-external-anthropic:CallWithBearerToken",
  "Resource": "*"
}
```

The existing workspace-scoped statement stays as it is. A role that authenticates only with SigV4 can leave this extra statement out.